# What happens to text pasted into the Claude Code prompt

A large paste into the Claude Code prompt passes through several stages, from the moment it lands in the input box to a later session that reuses it.

The first stage is collapsing. A paste of more than 800 characters, or of more than three lines, is replaced on screen by a short placeholder such as `[Pasted text #1 +120 lines]`. Exceeding either threshold is enough. The placeholder keeps the input box usable and doesn't shorten the message: the full content goes out on submission.

The second stage is cleanup. Pasted text can carry invisible Unicode characters, and Claude Code strips them when you press Enter.

The third stage is marking. On submission, the content behind each `[Pasted text #N]` placeholder reaches Claude marked as text you pasted from somewhere else, as opposed to text you typed. The marking isn't guaranteed. Pastes can arrive unmarked in some cases, such as your first session after an install.

The last stage is storage. Claude Code keeps the content behind every placeholder under `~/.claude/paste-cache/`. Because of that cache, a prompt recalled from command history and submitted again carries the full pasted content, even when the recall happens in a later session. The cache isn't permanent. Files older than `cleanupPeriodDays` are deleted under the retention sweep rules, so an old prompt in your history can point to pasted text that no longer exists.